The **Breakdown** tab (beta) of **Analytics** in the Claude government organization admin portal can display days more than 90 days in the past. This reach goes beyond the **Usage** section of the **Analytics** page, whose time windows run from **24 hours** to **90 days**. A limit still applies to the length of the range: **First day** and **Last day** can span at most 31 days, however far back they fall.